**Giving Claude data through the Claude API's MCP connector**

*Q: Our event agendas are MCP resources and work well in the Claude app. Now we're building our own booking app on the Claude API with the MCP connector, and Claude can't use them. What do we change?*

Add a tool that returns an agenda. The MCP connector is a beta feature that handles the connection to your MCP server, and it currently supports only tools, so your app can't use the agenda resources. When an app reaches the server only through the connector, any data Claude needs has to be offered as a tool. The same fix applies to other resource data: product manuals for a customer question app would need a tool so Claude can read them.